# Practice set: keep the thinking valid

An agent calls Claude Opus 5.6 through the Claude API. The model has preserved thinking: changing the system prompt, the tools, or an earlier message can invalidate later thinking and lead to a 400 error. Answers that use system messages (`role: "system"` entries in `messages`) require a model that accepts them.

**Problems**

1. The deploy tool has to be withdrawn partway through the conversation.
2. One request should produce a written recap with no tool calls.
3. The user types "skip the slow tests" while tools are running.
4. A reminder is relevant to the next turn only.
5. A reviewer's decision must be passed along after a batch of tool results.
6. The operator revises an instruction file that nobody else can edit.
7. The user supplies a style guide and expects Claude to follow it.

**Answers**

1. Leave `tools` alone. Append a system message containing a `tool_removal` block and send the beta header for that case. New tools, including those from an MCP server or plugin that connects, use `tool_addition`.
2. Set `tool_choice: {"type": "none"}` on that request and resend `tools` unchanged.
3. Add the words to the user message.
4. Send a system message that clears itself.
5. Begin the note with a line that introduces it. Claude Opus 5.6 might ignore a decision or handoff note after tool results that lacks such a line.
6. A file under the operator's sole control can go in a system message. It is loaded once, and each revision is appended as a further message.
7. It can go in a user message. A file that others can edit and that the user wouldn't expect Claude to trust belongs only in a `tool_result` block.